# Checklist before making Code Mode your default in Claude Code

Code Mode lets Claude write JavaScript that makes several tool calls in one step. It is experimental, off by default, and may change or be removed in any release. Work through these items before you enable it for daily use.

- **Put the switch in user settings.** To have Code Mode in every new session, save the block below in `~/.claude/settings.json` and start `claude`. Committing it to a project's settings files does nothing, because Claude Code ignores the variable there.

```json
{
  "env": {
    "CLAUDE_CODE_EXPERIMENTAL_CODE_MODE": "1"
  }
}
```

- **Update subagent definitions.** `REPL` is the tool that runs Claude's code. For each subagent that has a `tools` list and should use Code Mode, include it:

```yaml
tools: Read, Bash, REPL
```

- **Review what telemetry exports.** With OpenTelemetry events and metrics on, Code Mode needs v2.1.329 or later. Code can pick up a value from one call, for example a token in a file, and hand it to another. Keep `OTEL_LOG_TOOL_DETAILS` unset if such values shouldn't reach your OpenTelemetry backend.

- **Know the way out.** Changing the value to `0` in your shell, in `~/.claude/settings.json` or in a `--settings` file keeps Code Mode off, even if another place says `1`. Removing the variable from all of them and starting a new session also works.

- **Plan for unfinished sessions.** Once Code Mode is off, Claude Code refuses to resume sessions that ran in it. `claude --continue` and `claude --resume` need the variable at `1` for those.